# Design Note: A Table Comparing Workspace and Organization Limits

**Goal.** An internal dashboard should show, for each workspace, the value of every limiter beside the organization's value for it.

**Data source.** The Claude API lists a workspace's rate limits at `GET /v1/organizations/workspaces/{workspace_id}/rate_limits`. The path takes the ID of one workspace, so the dashboard makes a request for each workspace it displays. Requests set `include_inherited=true` so that inherited values are returned too.

**Row layout.** Each entry in the response's `data` array has a `limits` array, and each item in it becomes one row.

| Column | Field | Meaning |
|---|---|---|
| Workspace | entry `workspace_id` | ID of the Workspace the entry applies to |
| Organization entry | entry `rate_limit_id` | `id` of the organization's RateLimit entry that this entry applies to |
| Limiter | item `type` | For example `requests_per_minute` or `input_tokens_per_minute_cache_aware` |
| Workspace value | item `value` | The workspace's value for the limiter |
| Organization value | item `org_limit` | Reference figure for the same limiter type |
| Origin | item `source` | Where `value` comes from |

**Decision 1: display `value` directly.** It is the workspace-level override when `source.type` is `workspace` and the organization's value otherwise. In the second case it equals `org_limit`, so the dashboard needs no fallback logic of its own.

**Decision 2: treat `org_limit` as nullable.** It is `null` when the organization has configured no limit for that limiter type. Such cells read "not configured", and any comparison between the two value columns skips them.

**Decision 3: store `rate_limit_id`.** Since it holds the `id` of the organization's RateLimit entry, it links each row back to that organization-level record.